An elevator maintenance company routes outbound traffic through a gateway that forwards only headers on an approved list. Since the gateway went live, the tool that manages Claude in the dispatchers' Slack channels gets `404` on reads and writes alike.

A dropped header fits that symptom. The Claude Tag API is a beta, and without the beta header every one of its endpoints returns `404`. Each request has to arrive with:

```text
anthropic-beta: experimental-claude-tag-2026-10-21
```

Adding `anthropic-beta` to the gateway's list is the first thing to try. If the header is getting through and all endpoints still answer `404`, the other cause is that the API isn't enabled for the organization. The Claude Tag API is available to Claude Enterprise organizations only, so the team checks that theirs is one.